The `Anthropic` NuGet package is Anthropic's C# SDK for the Claude API. It targets .NET Standard 2.0+ and includes `IChatClient` integration, and its latest version is `13.25.0`. `com.anthropic:anthropic-java` is the Anthropic Java SDK, with `3.27.0` as its latest version. The Java SDK follows the builder pattern and handles async work through `CompletableFuture`.